**Authenticating a memory creation request on Google Cloud**

A request that adds a memory to a memory store uses a different credential on each route. Anthropic's example for the direct Claude API sends an Anthropic API key:

```bash
-H "Authorization: Bearer $ANTHROPIC_API_KEY"
```

Its example for the beta Create a Memory endpoint on Google Cloud (Anthropic managed) keeps the bearer format but puts a Google access token in place of the key:

```bash
-H "Authorization: Bearer $(gcloud auth application-default print-access-token)"
```

The token is produced by the gcloud CLI command `gcloud auth application-default print-access-token`.